Sofia's team rotates API credentials without warning, and she planned to write a wrapper that restarts Claude Code whenever a request is rejected.

If her credential comes from `apiKeyHelper`, the Claude Code setting that runs a command to produce it, the wrapper duplicates built-in behavior. Besides rerunning the command when its cache lifetime ends, Claude Code reruns it when a request to the Anthropic API, directly or through an LLM gateway, fails with `401` or `403`. In v2.1.246 or later, it also reruns the command before sending such a request when the cached output is a JWT that expired after the helper produced it.

Both reruns apply only when the helper's output is the credential Claude Code sends and `ANTHROPIC_AUTH_TOKEN` isn't set. Sofia checks her shell profile and removes an old export of that variable.